**I've called `availableReportTypes` on the TRES MCP GraphQL API and got back an `entitiesType`. Which export mutation goes with which value, and where can I filter by time?**

The `entitiesType` decides it, per the tres-report-advisor skill in the TRES Finance plugin for Claude Code:

| `entitiesType` | Export mutation |
|---|---|
| `ASSETS`, `BALANCE`, `HISTORICAL_BALANCE` | `organizationBalance` |
| `LEDGER` | `transaction` |
| `ACCOUNTS`, `GENERAL` | `internalAccount` |

For time filtering, the `transaction` export used by `LEDGER` reports supports `timestamp_Gte` and `timestamp_Lte`. After you run the matching mutation, poll the `report` query until `status=DONE` and take the `link` field.